**Question:** I want to read and update our organization's Claude Code managed settings configuration with the Anthropic Go SDK. What ID do I need to look up first?

**Answer:** Neither method takes an ID argument. The beta service `client.Beta.Organization.ClaudeCode.ManagedSettings.Configuration` works with the fixed path /v1/organizations/claude_code/managed_settings/configuration, so its methods take only a context and a params struct.

```go
client.Beta.Organization.ClaudeCode.ManagedSettings.Configuration.Get(ctx context.Context, query anthropic.BetaOrganizationClaudeCodeManagedSettingConfigurationGetParams) (*anthropic.BetaClaudeCodeManagedSettingsConfiguration, error)

client.Beta.Organization.ClaudeCode.ManagedSettings.Configuration.Update(ctx context.Context, params anthropic.BetaOrganizationClaudeCodeManagedSettingConfigurationUpdateParams) (*anthropic.BetaClaudeCodeManagedSettingsConfiguration, error)
```

`Get` reads the configuration with a GET request, and `Update` changes it with a POST request. Each returns `*anthropic.BetaClaudeCodeManagedSettingsConfiguration`. The params type names use the singular `ManagedSetting`, while the return type uses the plural `ManagedSettings`.